A fishing app's agent never mentions a popular tide-table site in its searches, and when an angler supplies a direct link to that site, the agent reports a failure. The developer filed these as two separate bugs.

They share one cause. The agent runs on Claude Managed Agents (beta header `managed-agents-2026-04-01`) in a cloud environment with `limited` networking, and the environment's `allowed_hosts` list does not match the tide site's host. That list applies to both web tools at runtime, each in its own way. `web_search` omits results from the unmatched host. `web_fetch` returns an error result with the code `url_not_allowed`.

Adding the host to `allowed_hosts` addresses both symptoms, provided the agent's per-tool lists and the organization's settings also allow it. Write the exact host, or start the entry with `*.` to match subdomains.